When does a clinical trial count as completed? One of two conditions marks the point: participants are no longer being examined, or the last participant has had the last study visit. That definition appears under Section 4.4, End of Study Definition, in the file `FDA-Clinical-Protocol-Template.md`, the NIH/FDA protocol template that the clinical-trial-protocol skill carries among its assets in Anthropic's anthropics/healthcare repository on GitHub.